**Where `defer_loading` belongs in a toolset entry**

`defer_loading` is not set at the top level of a `computer_toolset_20260801` entry. For Claude's computer use toolset it goes inside `configs`, the object that holds settings for individual member tools such as `screenshot` and `zoom`. Every enabled member must have the same value. When upgrading from `computer_20251124` or `computer_20250124` on the Claude API, relocate the option this way and delete any other options that toolset entries do not support.